**Q: I'm new to this and a bit nervous about letting an AI touch my document. Out of the box, Claude asks me before it changes anything in Google Docs, doesn't it?**

Yes, that is the default. The Claude for Google Workspace add-on, which Anthropic announced in public beta on October 6, 2026, starts in a mode called Ask before edits. In that mode, every change Claude wants to make appears as an approval card, and Claude waits for you to approve it. So if Claude proposes to rewrite a paragraph in your doc, you see a card for that change and Claude holds until you give approval. Ask before edits is the default for the add-on, which works in Google Docs, Sheets, and Slides.